**Q: How do I find out which SDK calls the user's Zoom client actually has available?**

Call `zoomSdk.getSupportedJsApis()` from the Zoom Apps SDK (`@zoom/appssdk`). It checks which APIs are available in the current Zoom client and returns an object with a single field, `supportedApis`, which is an array of API names as strings.

```javascript
const { supportedApis } = await zoomSdk.getSupportedJsApis();
// Returns: { supportedApis: ['getMeetingContext', 'shareApp', ...] }
```

The API reference in the zoom-apps-sdk skill of the Zoom plugin for Claude files this method under Initialization, next to `config(options)`, which must be called first. Names like `'getMeetingContext'` and `'shareApp'` in the array match the SDK method names.